**I've reviewed plenty of manuscripts and I'm skeptical. What concrete errors does Claude find when it compares a paper with its raw data?**

Claude Academy's worked example in Claude.ai, a mouse sleep deprivation study, shows several kinds:

- **Sample size:** the manuscript stated n=12 per group, but the data showed n=11 for the control group.
- **Wrong test:** an unpaired t-test was used on before/after corticosterone measurements from the same mice. The paper reported p=0.003, and the correct paired test gave p<0.001.
- **Imprecise p-values:** target quadrant time was reported as p=0.004 versus an actual 0.0001, and day 5 latency as p=0.02 versus 0.026.
- **Inconsistent methods:** the methods described unpaired t-tests for between-group comparisons, although the corticosterone data are paired samples.